Someone building a skill in the Agent Skills format may wonder whether extra folders are allowed, or whether certain folders must exist. Any additional file or directory is permitted, and no subdirectory is mandatory. A folder that contains only `SKILL.md` already meets the minimum. When an author does want a conventional way to sort code, documentation and static resources, the recommended names are `scripts/`, `references/` and `assets/`, in that order. These are organizing conventions rather than requirements of the format.